**Decision guide: finding the right tool group in the InfoTrack plugin for Claude**

InfoTrack's Claude marketplace listing presents the plugin as a way to reach, through Claude, what it calls Australia's leading legal, property and compliance search platform. This guide matches three kinds of work to the plugin's tools, going by the tool names.

**If the subject is an organisation,** look at the five `asic_mcp__` tools that name organisations.
- The lookups are split by name and number: `asic_mcp__lookup_organisation_name` and `asic_mcp__lookup_organisation_number`.
- Two tools are named for ordering extracts: `asic_mcp__order_organisation_extract` and `asic_mcp__order_organisation_relational_extract`.
- One is named for fetching an extract order: `asic_mcp__fetch_organisation_extract_order`.

**If the question is about bankruptcy,** three tools apply.
- The search by name is `bankruptcy_name_search`.
- The record extract is `bankruptcy_extract_record`.
- The context tool is `bankruptcy_mcp__get_bankruptcy_context`.

**If a contract is being prepared,** turn to the four tools prefixed `contract_prep__`.
- For NSW contract orders there is `contract_prep__create_nsw_contract_orders`.
- For certificates there are two tools, one named for getting the applicable ones, `contract_prep__get_applicable_certificates`, and one named for ordering, `contract_prep__order_certificates`.
- For front pages there is `contract_prep__update_front_pages`.

A prefix is usually enough to place a tool in its group. The bankruptcy group is the irregular one among these three, because only one of its tools has a double-underscore prefix and the other two simply start with `bankruptcy_`.